Musicians using a playlist-building agent on the Claude API often add "nothing slower than that" while Claude is still searching the catalog. The developer needs a spot for those words.

They belong in the user message that returns the tool results. Add them as a text block after the last `tool_result`, before that message is sent:

```json
{
  "role": "user",
  "content": [
    { "type": "tool_result", "tool_use_id": "toolu_01", "content": "12 tracks found" },
    { "type": "text", "text": "Nothing slower than that, please." }
  ]
}
```

Timing matters on models with preserved thinking, since changing a message already sent can invalidate the thinking after it.

Two cases forbid the extra block. If the same turn also called a server tool that has no result yet, or used programmatic tool calling, the message must contain only `tool_result` blocks. Hold the text and add it to the next user message.